**What a message thread holds**

A message thread (beta, the `thread` parameter of the Claude Messages API) holds three things. The first is the conversation that the API sends to the model. The second is the `system` and `tools` from the create request that started the thread. The third is a fingerprint of the fixed fields, the request fields that must stay the same, which the API uses to check later requests. Files are held by reference, so keep every file the conversation uses available while you use the thread.